Before approving an AI coding tool for her department, an engineering director wants numbers from a company that runs many services, not just a demo on a small project.

One example appears in Anthropic's October 6, 2025 article "Optimize code performance quickly." It says that Ramp uses Claude Code, Anthropic's agentic terminal coding tool, to accelerate delivery across hundreds of services. Anthropic reported three results for Ramp:

- 1M+ lines of AI-suggested code in 30 days
- 80% reduction in incident triage time
- 50% weekly active usage across engineering teams

The first figure concerns output, the second concerns triage, meaning the initial sorting and assessment of incidents, and the third concerns adoption. She can cite them in her proposal as results Anthropic published for Ramp, with the article's date attached.